`fetch-sample.sh` is the download script of the Binder Gauntlet sample in Anthropic's life-sciences repository. It is about forty lines long and contacts only `files.rcsb.org` and `rest.uniprot.org`. It creates `target/` and `controls/` in the directory it is run from, with everything except the alignment. The sample README says to read the script first and to run it from an empty working folder outside the repository, so that fetched files never end up in a commit.

```bash
mkdir ~/binder-run && cd ~/binder-run
sh <path-to-this-repository>/binder-gauntlet/sample/fetch-sample.sh
```